**Q: I was going to paste "your memory files live in directory X" into my agent's system prompt. Is that needed with Claude Managed Agents memory stores?**

You can skip it. When a memory store (the beta feature for memory that persists across sessions) is attached and mounted in a session, the platform adds a note about each mount to the system prompt automatically, and that note tells the agent where to look.

Your part is to say what the store holds. The `description` set at creation is passed to the agent for exactly that purpose, so make it informative. In Python:

```python
store = client.beta.memory_stores.create(
    name="Team Conventions",
    description="Coding style rules and past review feedback for this repo.",
)
```

On Amazon Bedrock the agent reaches a store through service-run memory tools, with no mounted directory.